Helpdesk technician Bao has a habit when an app needs a major version jump: uninstall it, then install fresh. He is about to do that on a batch of Windows 10 desktops that run the MSIX install of Claude Desktop, ahead of the company's move from its cloud provider to Claude Enterprise.

On these machines the habit risks the work that users expect to keep. With the MSIX install on Windows versions before Windows 11 (build 22000), uninstalling or resetting Claude can delete the Claude (third-party) data, which belongs to the app as it ran on the cloud provider. Bao should update Claude in place and avoid both uninstall and reset. The target is Claude Desktop 4.16336.0 or later, installed before the configuration change, with higher minimums for cases such as the migration of memory (6.6395.0).